**Once the preserved thinking migration finishes, what do I have to paste into my pull request description?**

Use the output of Report, the fifth and last step of `/claude-api preserved-thinking-migration` in the `claude-api` skill. It summarizes each cause, the change made for that cause, and the counts before and after. The causes are the edits to the `system` prompt, `tools`, or earlier messages that invalidate `thinking` blocks under preserved thinking.

A second comparison is conditional: if your project has an eval, the skill also compares scores and token usage with and without dropped `thinking` blocks. That gives reviewers quality and token figures next to the counts. A project with no eval still gets the summary of causes, changes, and counts.